**Design note: reconciling an application's records with Claude Files API storage**

Our report tool keeps a table of file IDs, the identifiers that the Claude Files API returns on upload. A nightly Python job checks that table against storage in both directions.

**Direction one: do our recorded files still exist?** The job sends recorded IDs to the list endpoint as `ids[]` query parameters, in batches of at most 100, the maximum for one request. These requests carry no `page` or `limit`, since neither is allowed alongside `ids[]`. Each batch yields a single page whose `next_page` is `null`, so no paging loop is needed. An unresolvable ID raises no error and is just absent from `data`, so the job finds gaps by subtraction:

```python
def find_missing(requested_ids, returned_ids):
    return set(requested_ids) - set(returned_ids)
```

**Direction two: is anything stored that we no longer track?** This question needs the full inventory from `client.files.list()`, which arrives newest first. The default page holds 20 files and the ceiling is 1,000, so the job uses a larger `limit` to make fewer requests. It moves forward by passing each response's `next_page` cursor back as `page`. The SDK's auto-pagination helpers are the alternative to a hand-written loop, because the plain call gives only the first page.

**Cleanup.** For each untracked file, the job logs its details and then deletes it from the workspace:

```python
def remove_untracked(client, file_id):
    print(client.files.retrieve_metadata(file_id))
    client.files.delete(file_id)
```